A fishing-charter aggregator checks five marinas' pages each morning, and its developer launches a fresh browser per marina, assuming each finished run shuts its browser down.

That assumption is wrong for the browser toolset, a beta class in Anthropic's Python and TypeScript SDKs. The tool runner, which runs the agentic loop, never closes the toolset. One driver instance, the object operating the browser, can serve all five runs, and the developer closes it afterward. In Python, a `with` block handles that:

```python
with ExampleBrowser() as browser:  # made-up provider; use a real driver class
    for task in tasks:
        runner = client.beta.messages.tool_runner(
            model="claude-opus-5-6",
            max_tokens=1024,
            tools=[browser],
            messages=[{"role": "user", "content": task}],
        )
        for message in runner:
            print(message)
```

Here `client` is `Anthropic()` and `tasks` is a list of prompts. In TypeScript, put the runs in `try` and call `await browser.close()` in `finally`.